Four campaign owners report to Ingrid at a sportswear brand, and each hands in briefs in a different shape. She has just coached Claude Cowork through one brief and doesn't want to repeat that coaching every time.

A custom skill saves that work so it runs with her standards from then on. Ingrid first tells Claude her own rules for the task, such as the brand voice and metrics framework, then writes:

```
Make what we've done in this task so far into a skill called /campaign-brief.
```

She reviews the skill and saves it if Claude hasn't already. The `/campaign-brief` skill now carries her template, brand voice and metrics framework. Sharing it with teammates means every campaign owner starts from the same structure, and stakeholders see one consistent brief format no matter who runs the program.